**Built-in tools and GitHub tools in a single agent**

An assistant that works with GitHub doesn't have to give up the built-in tools of Claude Managed Agents (beta). Declare GitHub's Model Context Protocol (MCP) server under the name `github`, then list two toolsets: the built-in one and one that refers to that name.

```python
servers = [{"type": "url", "name": "github", "url": "https://api.githubcopilot.com/mcp/"}]
toolsets = [
    {"type": "agent_toolset_20260401"},
    {"type": "mcp_toolset", "mcp_server_name": "github"},
]

agent = client.beta.agents.create(
    name="GitHub Assistant",
    model="claude-opus-5-6",
    mcp_servers=servers,
    tools=toolsets,
)
```

Both lists are passed to `client.beta.agents.create`, the Python SDK method that creates the agent.